**I'm new to AI tools. Do I have to build some special dataset about my students before Claude for Teachers can plan lessons for them?**

You can start from the records you already keep. Claude for Teachers works with existing class data such as your roster, student scores, attendance and your own notes. From that material it can plan differentiated lessons, which are lessons that give each group of students in the class work suited to that group. If your scores and notes show several groups with different needs, Claude for Teachers can plan for each of them. The product comes from Anthropic and is free for verified US K-12 educators.